Capability paths on a Claude Models API model object start at `capabilities` and end at `supported`. The path `capabilities.image_input.supported` reports vision, and `capabilities.thinking.types.adaptive.supported` reports adaptive thinking. Structured outputs appear at `capabilities.structured_outputs.supported`, and context management at `capabilities.context_management.supported`. In the Anthropic Python SDK, where `capabilities` can be `None`, they are read behind a guard:

```python
m = client.models.retrieve("claude-opus-4-8")
if caps := m.capabilities:
    caps.image_input.supported
    caps.thinking.types.adaptive.supported
    caps.structured_outputs.supported
    caps.context_management.supported
```